**Q: Apart from authentication, which headers does the Managed Agents call for listing a thread's events understand?**

Three are defined for the beta List Session Thread Events endpoint (`GET /v1/sessions/{session_id}/threads/{thread_id}/events`) in the Claude API, and all three are marked optional:

- `anthropic-version` is a string.
- `anthropic-beta` is an array of `AnthropicBeta` values.
- `anthropic-workspace-id` is a string.

The reference examples for the Claude API, Claude Platform on AWS and Google Cloud (Anthropic managed) all send `anthropic-version: 2026-10-21` and `anthropic-beta: managed-agents-2026-04-01`. Only the Claude Platform on AWS example also sends `anthropic-workspace-id`, which it sets to `$ANTHROPIC_AWS_WORKSPACE_ID`.